During a cleanup week, Felix, a consultant for a media company, inherits three callback registrations in the client's Anthropic organization. He has their IDs. One he wants to inspect, one he wants to change, and one belongs to a service that no longer exists.

Each job is a single beta call in the Anthropic TypeScript SDK. The resource `client.beta.organization.webhooks` works on one organization webhook endpoint when given its ID as the first argument:

```ts
const webhooks = client.beta.organization.webhooks;
await webhooks.retrieve(webhookEndpointID, { ...params }); // GET
await webhooks.update(webhookEndpointID, { ...params });   // POST
await webhooks.delete(webhookEndpointID, { ...params });   // DELETE
```

The shared path is /v1/organizations/webhooks/{webhook_endpoint_id}. Reading and updating both yield a `BetaOrganizationWebhookEndpoint`, and deleting yields a `BetaDeletedOrganizationWebhookEndpoint`. Felix passes a different ID to each call.